To show how a company generates and uses cash, a data pack reports three flows and their result. Capex, acquisitions and asset sales fall under investing. Debt issuance/repayment, equity and dividends fall under financing. Operating cash flow is the third, preferably presented by the indirect method. Beginning and ending cash balances appear alongside the net change in cash. The datapack-builder skill, found in the Investment Banking plugin of the anthropics/financial-services GitHub repository, assigns these contents to Tab 4, the Cash Flow Statement.